**In Python I grab `summary.content[0]` straight after requesting a summary from Claude. Safe?**

No. With on-demand compaction on the Claude API (beta, header `compact-2026-09-04`), a summarization that fails still comes back as HTTP 200, just with an empty `content` list, so that index can point at nothing. The `compaction` block, which holds the summary and its signature, exists only if the summarization call finished normally, wrote text and called no tool. In any other case `stop_reason` holds whatever value that call ended with, such as `"tool_use"` or `"max_tokens"`. Test it first:

```python
summary = client.beta.messages.create(
    model="claude-opus-5-6",
    max_tokens=16000,
    betas=["compact-2026-09-04"],
    messages=history,
    compaction={"type": "summarize"},
)
if summary.stop_reason == "compaction":
    history = [{"role": "assistant", "content": summary.content}]
```